An IT administrator at a mid-sized publisher, Hannah, gets a request from the editors: they want Claude to work with the company's shared files and mail. She has already set up who can open which folders, and her question is whether connecting an assistant would bypass that setup.

The marketplace listing for the Microsoft 365 plugin for Claude speaks to this directly. The plugin gives access to SharePoint, OneDrive, Outlook and Teams in Claude, and the listing says: "Make Microsoft 365 a native part of your Claude workflows while respecting all existing permissions and security controls."

Two claims sit in that sentence. The first is that Microsoft 365 becomes a native part of work done in Claude. The second, the one Hannah asked about, is that existing permissions and security controls are all respected. By the listing's account, the access rules she has already configured continue to apply.